**Reading one round without rebuilding it from patches**

Finding out what a system prompt looked like at a given round of eval hill-climbing would mean replaying patches if diffs were the only record. The `/claude-api hillclimb` loop for Claude-powered apps avoids that work by copying the complete post-change artifact into each round's own directory. Whether the target is a system prompt, a skill file or another artifact, the whole text is there to open. This copy is the round's snapshot in `vN/`, named for example `vN/skill.md`.